A cleared message, in the Claude Messages API, is a turn-scoped `role: "system"` entry (`clear_at: "next_user_message"`, beta header `mid-conversation-system-clear-at-2026-08-21`, select models) that no longer renders because a later user message has arrived. It remains part of the conversation history, so every later request must include it in `messages` byte-for-byte. Dropping it, changing when it clears or rebuilding its text all count as edits. On models with preserved thinking, such an edit makes later thinking blocks fail the prefix check, and a 400 error can result.